The earlier HIPAA configuration is a setting that a Claude organization might have in place of the unified HIPAA configuration, which is an organization setting on Claude Enterprise plans. The earlier one applies to Claude Code (local mode) and Cowork (local mode), meaning local sessions as opposed to cloud sessions. Under it, Claude Code cloud sessions, cloud scheduled tasks, and Remote Control aren't available.